Calling `files()` on a client in the Anthropic Rust SDK returns the handle for the Claude Files API, the feature that lets a file be uploaded and then named by its ID in a message. No beta header is needed to use it. Every file operation hangs off that call: `upload`, `download`, `list`, `retrieve_metadata` and `delete`.

```rust
use anthropic::Upload;

let upload = Upload::from_path("report.pdf").await?.content_type("application/pdf");
let file = client.files().upload(upload).await?;
```